Can a customer get the help bot to produce an essay or some code? If so, Claude Platform classifies that Claude-based offering as promptable. If the bot instead sticks to the developer's help content for its answers and turns down every other request, the offering is non-promptable. The support assistant is one of the platform's examples of similar products that receive different classifications through a small product decision.